A farm-advisory agent is asked to read a weather bureau's frost forecast. The farmer pasted the link straight into the chat, yet the fetch returns `url_not_allowed`. The agent runs on Claude Managed Agents in a cloud environment whose networking is set to `limited`.

The environment's host list is the cause. On October 7, 2026, cloud environments with `limited` networking began applying `allowed_hosts` to the `web_fetch` tool. A call for a URL on a host that the list does not match returns a `url_not_allowed` error result to the agent.

Adding the weather bureau's host to `allowed_hosts` lets the tool reach the page. The same entry also opens that host to the sandbox, so the developer should add it only if sandbox access to the host is acceptable too.